**Exercise with answers: one unresponsive MCP server, three workers**

A lab has three self-hosted workers for Claude Managed Agents, which is in beta under the header `managed-agents-2026-04-01`. One uses the Python SDK, one the TypeScript SDK and one the Go SDK. Each wraps the same MCP server and calls it through an MCP client with no timeout. The server accepts a call from each worker at the same moment and then never replies.

**1. Which worker produces an error tool result first?**
The TypeScript worker does, after about a minute. The other two take 325 seconds.

**2. Why do the times differ when the server is the same?**
Each SDK falls back on a backstop, the limit that ends a hung call when the client sets none, and the backstops are different mechanisms. TypeScript's is the default request timeout of the MCP SDK. Python's and Go's is the worker's tool call limit.

**3. Three minutes in, the Python and Go calls have no result. Is something else broken?**
That observation alone doesn't show a second fault. Three minutes is 180 seconds, and both SDKs keep waiting until the worker's tool call limit fires at 325 seconds, which is 145 seconds later.

**4. Does the 325-second figure come from the MCP client?**
No. It is the tool call limit of the worker in the Python and Go SDKs, and it ends the hang here because the MCP client has no timeout.

**5. What should change in all three workers?**
Set a timeout on the MCP client. Until that is done, the error tool result for a hung call depends on the backstop: about a minute in TypeScript, 325 seconds in Python and Go.